An archive search for a family history app has completed, but delivering it to Claude fails with a 404 error and the code `thread_not_found`. The developer's stopgap is to tell the user to start over, which throws the search away.

Nothing needs to be lost. For async tools on a message thread in the Claude Messages API, recovery means replaying the conversation from your own copy in a new create request, the kind of request that starts a thread, with the result included. A create request accepts every result that a request without `thread` accepts, so the archive result can go in. This requires the app to keep its own copy of the conversation.

The replay path may be needed more than once. The new thread can expire too, and on some threads each request with a later result returns the error again.